**The TTLT equation**

Time to last token (TTLT) is the number of seconds a Claude-powered agent task takes from start to finish. The Claude Cookbook's latency optimization notebook models it as:

TTLT ≈ calls × TTFT + output tokens ÷ OTPS + additional client- or server-side latency

TTFT, time to first token, is the wait before a model call starts responding, and it is counted once per call. OTPS, output tokens per second, is the generation rate, so the middle term is the time spent writing all output. The last term covers time outside the model, such as tool lookups or network hops. Improving any term lowers the total.